**Context and auto-compact warnings in Claude Code**

A context or auto-compact warning in Claude Code is not a usage limit. It means the conversation has grown close to the session's auto-compact window, which is the threshold where Claude Code summarizes older history to free space. An admin who gets a question about this warning should point the developer toward reducing token usage, for example by running `/clear` to start fresh when switching to unrelated work.